**Comparison: two ways a tool call is refused in Claude Managed Agents**

A refusal in a Claude Managed Agents session can come from your client or from the server. The agent learns of both through the tool result, but the two differ in who decides and in what the agent reads.

| | Client denial | Server denial of a high-risk call |
|---|---|---|
| Policy | `always_ask`, or an `auto` call that paused | `auto`, where the server evaluates each call |
| Who decides | You, with a `user.tool_confirmation` event | The server |
| What the agent receives | Your optional `deny_message`, delivered as the rejected tool result | An error tool result, `Permission to use {tool_name} has been denied.`, with `is_error: true` |
| Pause first | The call waits for your answer | None; the session keeps running |
| Client's choice | `allow` or `deny` | None; the denial cannot be overridden |

**Client denial.** The same event type approves and rejects. Its `tool_use_id` holds the `sevt_...` ID of the triggering `agent.tool_use`, `agent.mcp_tool_use` or `agent.custom_tool_use` event, never a `toolu_` ID:

```json
{ "type": "user.tool_confirmation", "tool_use_id": "sevt_abc123", "result": "allow" }
{ "type": "user.tool_confirmation", "tool_use_id": "sevt_def456", "result": "deny", "deny_message": "Read .env.example instead" }
```

The second line steers as well as refuses. Because the agent reads `Read .env.example instead` in place of the tool's output, it can adjust its approach and open the suggested file.

**Server denial.** The tool does not run, and there is nothing for the client to answer. Sending a confirmation anyway produces a 400, as it does for any event whose `evaluated_permission` field is something other than `"ask"`.